Jun is adding video consultations to an interior design app written in React. The token endpoint already works, and now the page has to fetch a token, load the call interface and give it somewhere to appear.

The React example for the Zoom Video SDK UI Toolkit in the Zoom plugin for Claude does this in a `'use client'` component. An async function inside `useEffect` POSTs to the backend for the JWT signature, then imports the toolkit and its CSS dynamically:

```typescript
const response = await fetch('/api/zoom-token', {
  method: 'POST',
  body: JSON.stringify({ sessionName, userName, role: 1 })
});
const { signature } = await response.json();

const uitoolkitModule = await import('@zoom/videosdk-zoom-ui-toolkit');
const uitoolkit = uitoolkitModule.default;

// @ts-ignore
await import('@zoom/videosdk-ui-toolkit/dist/videosdk-zoom-ui-toolkit.css');
```

The toolkit object is the module's default export. The session renders into a `div` held by a ref:

```typescript
return <div ref={containerRef} style={{ width: '100%', height: '100vh' }} />;
```